Incoming tickets at a parking-garage operator get a one-word label from Claude: billing, access or damage. The developer would like Claude to skip the reasoning step and go straight to the label.

That step is called thinking, and the Messages API has it on by default. The request field that turns it off looks like this:

```json
"thinking": {"type": "disabled"}
```

The value `"disabled"` works only on models that accept it, so the developer should confirm that the chosen model does before relying on it. The reverse case also exists: where thinking is off by default, setting `thinking` in the request turns it on, for example with `{"type": "adaptive"}`. This switch belongs to the Messages API. In Managed Agents, thinking is always on and the agent definition has no `thinking` field.